If you want to approve every sign-in that Claude makes with a stored website password, including each sign-in by a scheduled task, keep the saved login on "Ask every time." Your passkey approves the sign-in and also locks the encrypted password, so losing it means typing the password in again. After signing in, Claude can still stay signed in without a new prompt. Saved logins are a beta feature gradually arriving for US users on Pro, Max, and Ultra plans.